**Q: We only have money to file a handful of patents. My understanding is that the invention-intake skill in Anthropic's ip-legal plugin takes our budget into account when it recommends something. Is that right?**

Yes. The `/ip-legal:invention-intake` skill in the claude-for-legal repository reads a filing budget posture from your practice profile, and that posture shapes the recommendation in the output. The skill describes three postures. Aggressive means filing everything that passes the screen. Selective means filing the best few. Minimal means filing only what the business needs to protect. The posture comes from the plugin's `CLAUDE.md` practice profile, which the skill tells Claude to read before it reads the invention disclosure.